Prompts are the instructions a user gives Claude in natural language during a conversation. Anthropic's "Skills explained" guide (March 5, 2026) describes them as "ephemeral, conversational, and reactive," since the user supplies context and direction in the moment. They are the primary way of interacting with Claude, but they do not persist across conversations. For repeated workflows or specialized knowledge, the guide suggests capturing prompts as Skills (folders of instructions, scripts and resources) or as project instructions.